A developer at a parking-garage payments vendor has verified the chart and image digests for a Claude Enterprise MCP tunnel, but she can't tell whether her settings will really start those same images on Kubernetes.

Rendering the chart to a file answers that before any install. She runs this from the directory that contains `values.yaml`, filling in the chart version and digest that she verified:

```bash
helm template mcp-tunnel \
  oci://us-docker.pkg.dev/anthropic-public-registry/charts/tunnel:<chart-version>@<chart-digest> \
  -n mcp-tunnel \
  -f values.yaml > rendered.yaml
```

She then reads `rendered.yaml` and confirms that every `image` carries a digest from her verified set. One exception is expected: if she built an image on top of a verified one for a forward proxy, that image shows her own digest.